Support replies at a camping-gear rental site changed tone over a weekend, though the last commit to the Terraform repository was three weeks old. The team manages its Claude Platform resources with the Anthropic Terraform provider (`anthropics/anthropic`) and suspects that someone edited a setting by hand.

A change made outside Terraform to a managed resource is called drift. The way to catch it is to run a plan on a schedule, so that detection doesn't wait for the next code change:

```bash
terraform plan
```

The same schedule should include `terraform plan -refresh-only`. That second command shows a federation rule that someone enabled in another workspace, provided that no `terraform apply` has run since the rule was enabled.